**One more internal tool, months later**

Rahul's team at a bicycle retailer already lets Claude reach their document server over a private connection. They have now built a search tool, and Rahul has blocked out a day for issuing a new certificate and reconfiguring the network agent.

MCP Tunnels (private beta), the feature behind that connection, needs neither. Its wildcard certificate covers all subdomains, so adding an MCP server requires no certificate changes and no changes to cloudflared, Cloudflare's tunnel agent. Rahul adds a route to the config of the MCP Gateway, which routes requests by subdomain:

```yaml
routes:
  docs: http://docs-mcp.internal:8080
  search: http://search-mcp.internal:8080
```

He applies the change with `docker compose restart mcp-gateway`, or with `helm upgrade` on Kubernetes. The new hostname, such as `search.abcd1234.tunnel.anthropic.com`, then has to be registered in Claude, which an organization admin does in claude.ai under Organization Settings → Connectors.